For a user who signed in to Claude through their organization's single sign-on (SSO), the signed JWT that Claude presents to a connector's authorization server can come from the organization's identity provider. That provider creates the token, signs it, and does so under an issuer URL of its own. Enterprise Managed Auth, available on Claude Team and Enterprise plans, calls this kind of identity assertion identity provider-issued.